A nightly sync job at an insurance company retries every failed request identically, so it loops on errors that mean very different things. The job reads local sessions (those on users' machines) from the Compliance API under `/v1/compliance/apps/sessions/local` in a Claude Enterprise organization, and the responses tell it how to react.

A 404 with the message `Local sessions are not available.` comes from all three local endpoints (list, retrieve, and messages) when local sessions are not available to the parent organization. The job should surface that to a person. A 503 means that session listings or captured content are temporarily unavailable, so trying later makes sense.

Throttling is simpler than for cloud sessions. Local endpoints count only against the shared Compliance API rate limit. The second request budget that governs the remote session endpoints does not apply to them, so the job tracks one limit for these calls.